**Q: What does Claude Code actually send if I turn on OpenTelemetry? And can I tell whether anyone uses the internal plugins we built?**

Once you enable telemetry, Claude Code can export OpenTelemetry data on sessions, active time, lines of code, commits, pull requests, tokens and cost. You can break those figures down by user, team and model. The export works whether Claude Code runs on developer machines or on cloud workstations.

For your plugins, yes. Anthropic's October 27, 2026 article on managing Claude Code costs and ROI on Google Cloud says the most recent Claude Code releases also split usage by skill, plugin, agent and MCP server. That lets you see which of your organization's internal skills and plugins get adopted, beyond the overall usage totals.